So that an advisor or a reviewer can trace a number in a client meeting prep doc back to the system that supplied it, each returned citation stays tied to its own figure. It may sit right next to the value, or the value may point to a numbered note beneath its table. Reassigning the citation to a different figure is not allowed, and neither is removing it. These are Claude's instructions under the pre-meeting skill of Claude for Financial Advisors, a plugin published by Anthropic.